**Q: I'm new to all this. What kinds of jobs is generative AI naturally good at?**

Start with tasks that resemble patterns the model has seen many times. Summarizing, reformatting and explaining common concepts are the examples that Claude Academy gives in its AI Capabilities and Limitations course, which calls this the capability zone of Next Token Prediction, the mechanism by which a model writes word by word based on what tends to follow what. Ask for an explanation of a popular, well-documented idea in your field and the output tends to be smooth, confident and largely accurate. Note the word "largely": even in the capability zone, the course has learners spot-check the content.